The "Claude in Chrome extension detected" dialog can appear when you start `claude`, and your answer sets Claude Code's **Enabled by default** option, which connects Chrome automatically. **Yes, use my browser** turns the option on and connects the current session. **No, keep browser tools off** turns it off, and Claude Code stops offering to set up Chrome. Pressing Esc has the same effect as choosing No. To change the answer for later sessions, run `/chrome`.